**Repository lists, ports, paths and hosts that Claude Code ignores**

`excludedCommands`, `ignoreViolations`, `allowedDomains`, `allowUnixSockets` and `allowMachLookup` list entries in a repository's `.claude` settings files are ignored for sandboxed commands once managed settings restrict repositories. The same goes for port values in `httpProxyPort` and `socksProxyPort`, write paths from `allowWrite`, `Edit` allow rules and `additionalDirectories`, and hosts from `WebFetch` allow rules. The restriction applies in Claude Code v2.1.285 or later when managed settings set `sandbox.enabled` to `true` together with `sandbox.network.allowManagedDomainsOnly` set to `true` or `sandbox.allowUnsandboxedCommands` set to `false`.